The **Custom audience mapping** on a deployment's Keycloak client maps from the identity provider to the realm's issuer URL, such as `https://keycloak.example.com/realms/tickets`. To test it for a self-hosted Claude Managed Agents deployment, change its value and have the test agent call a tool in a new session. The session's deployment log must hold an `answer` of `invalid_grant`. Undo the edit and check that the same call works. While the edit is in place, it can stop any agent.